Resumable Messages has a gap in fallback coverage on the Claude Messages API. A request that resumes after `max_tokens`, or after the server timeout, gets no fallback. Server-side fallback, the beta feature that otherwise retries a refused request on another model, doesn't run on those resuming requests. The rule covers both stopping causes alike: the token limit and the timeout on the server.